# How to show accurate status in a host UI with the TypeScript Claude Agent SDK

These steps use fields added or changed in versions 0.3.295 to 0.3.301 of the TypeScript Claude Agent SDK.

**Display the CLI version at connection time.** Read `claude_code_version` from the `initialize` control response. Version 0.3.296 added it so that clients have the version ahead of the first turn. That release also gave `AgentDefinition` an `autoCompactWindow` field, so a subagent in your view may auto-compact earlier than the main conversation's window.

**Show when a scheduled job runs next.** The CronCreate and CronList tool outputs gained `nextFireAt` in 0.3.299. It is the next run's time in epoch milliseconds, and it is optional, so handle its absence.

**Lay out MCP forms in the server's order.** If your transport keeps no JSON object key order, sort fields by `property_order` on the `elicitation` control request. Added in 0.3.299, it lists a form's field names as the MCP (Model Context Protocol) server listed them.

**Word usage-limit warnings correctly.** `overageEnabled`, added to `SDKRateLimitInfo` in 0.3.295, tells you on a usage-limit warning whether the account has extra usage turned on.

**Watch large pastes.** The 0.3.295 release made `pasted_content` on a user message be ignored once it holds over 1,000 entries and blocks in all. Count before sending, and tell the user.

**Recognize a full disk.** Version 0.3.301 changed the error for a login that a full disk keeps from refreshing. `error` became `invalid_request` where it had been `authentication_failed`, and `api_error_status` became `null` where it had been 401.